Some applications wrap the tool runner of the `anthropic` Python SDK in their own loop and assemble the conversation's `messages` by hand. After switching from the client-side `compaction_control` argument, removed in 1.x, to the server-side compaction beta (`compact-2026-01-12`), such a loop needs a review. Appending only selected blocks is not enough, because compaction blocks have to be kept too. The value to append is the entire `message.content`.